Halfway through a long planning chat in claude.ai, restaurant owner Mei scrolls up and finds two versions of her task tracker's board. The upper one appeared this morning, and the lower one arrived after she asked Claude to show something else. She isn't sure which to trust.

Both come from an interactive connector, a connector that displays an app from its service inside a Claude conversation. When Mei asks to see something else, Claude can add a new copy of the app to the conversation. The earlier copy stays where it was, and it can be out of date. She should work in the newest copy, which here is the lower board. To view a different project, she asks Claude for it and then continues in whichever copy was added last.